An operations analyst writing an internal note wondered why Anthropic released a deep-search feature and a link to Google's office tools on the same day, since they seemed unrelated. Anthropic's own explanation ties them to one goal. Earlier in 2025 the company had introduced its vision of Claude as a collaborative partner that delivers hours of work in minutes. In the April 15, 2025 announcement of Research and the Google Workspace integration, Anthropic said it was pursuing that vision in two ways: by expanding the context that Claude has access to, and by expanding the kinds of outputs people can generate with Claude for personal and professional work. Research and the Workspace connection were presented as steps along that line.